A quality manager at an orthopedic manufacturer is helping plan a study. His questions fall outside classification and approval routes: where to look up a product's identifier, which rule covers his quality system, and where the broader rules sit.

The Clinical Trial Protocol skill, a Claude Code skill in Anthropic's anthropics/healthcare repository, groups three resources under "Other" in its table of FDA device regulations and databases.

For device identifiers, the skill points to GUDID at https://accessgudid.nlm.nih.gov/. For quality system requirements, it points to 21 CFR 820, which it labels QSR. For general device regulations, it points to 21 CFR 800-1299, searchable at https://www.accessdata.fda.gov/scripts/cdrh/cfdocs/cfcfr/CFRSearch.cfm.

The table belongs to the device-specific research, which runs only when the metadata's `intervention_type` is "device".